Devon, a product lead at a scheduling software company, has drafted a plan to change his pricing tiers. What he wants is an argument about it: someone to object, someone to supply background he lacks, and a clear view of what each option costs him. One tidy paragraph of advice would hide the disagreement he is looking for.

The SuperMe plugin in the Claude marketplace describes this format. According to its listing, a user who asks for advice, ideas, or feedback will see "constructive pushback, key context, and relevant trade-offs debated in real time by the actual people who've done the work—not just a single, summarized chat response." The listing says these perspectives come from top operator profiles across product, growth, and marketing.

Devon can select "Add to Claude" on the SuperMe page at claude.com/marketplace/plugins/superme and then ask for feedback on his pricing plan.